**Q: We're a Rails shop and all our tests are in RSpec. I heard the Ruby LSP plugin for Claude Code can be extended for both of those. Did I hear right?**

You did. The Ruby LSP plugin has an extensible add-on system, and its Claude marketplace listing names two supported extensions directly: Ruby LSP Rails and RSpec. The system supports other community extensions as well.

The add-ons extend a base that integrates the Ruby Language Server into Claude Code and is built on Shopify's open-source Ruby LSP implementation. That base provides features such as go-to-definition, find references, rename symbol and diagnostics, and it supports `.rb`, `.rake`, `.gemspec`, `.ru` and `.erb` files.